**Will setting `ANTHROPIC_OPEN_TELEMETRY_PROPAGATION=false` make my Anthropic SDK spans disappear? A teammate says it kills tracing.**

Your teammate is mistaken: the SDK still emits spans. Propagation controls only whether the Anthropic SDK sends trace context and baggage headers with its requests. It is on by default, and `ANTHROPIC_OPEN_TELEMETRY_PROPAGATION=false` stops those headers. A typical reason to turn it off is that your HTTP client instrumentation already sends them.

You can also set it in code through the `propagation` option, which is `option.WithOpenTelemetryPropagation()` in Go and `OpenTelemetry::propagation()` in Rust. Every SDK offers this option except C#.

Turning spans off entirely is a separate switch, `ANTHROPIC_OPEN_TELEMETRY=false`.